Onboarding notes for an airline-lounge concierge app need one rule of thumb: when a Go field is left empty, does it reach the Claude API? The team lead's draft says that required fields always go out, which is only partly right.

The Anthropic Go SDK follows the `omitzero` semantics of `encoding/json` in Go 1.24+. For the request body or query, a zero value falls into one of three groups:

- **Sent:** required primitives such as `int64` or `string`, and required `time.Time`. Their tag is `api:"required"` without `omitzero`.
- **Sent only if set:** `param.Opt[T]` fields, the type of most optional primitives, tagged `omitzero`. Writing `anthropic.Int(0)` counts as setting one.
- **Left out, even when required:** maps, slices, string enums such as `Model`, and structs other than `time.Time`, also tagged `omitzero`.

The SDK doesn't check that required body or query fields were filled in.